**How many tokens does just declaring `computer_toolset_20260801` cost, and can I trim it?**

Expect roughly 4,500 extra input tokens per request with the default members. The figure is about 4,590 on Claude Sonnet 5 and about 4,520 on the other supported models. That overhead pays for the definitions of the member tools in Claude's computer use toolset (such as `screenshot` and `left_click`) and for the tool use system prompt.

Turning off the `zoom` member through `configs` saves about 410 of those tokens:

```json
{
  "type": "computer_toolset_20260801",
  "configs": {
    "zoom": { "enabled": false }
  }
}
```

The trade-off is that `zoom` is what lets the model inspect a region at full resolution. Check `usage` in the response for the exact count.